**A plugin that works for you and fails for others**

An administrator tests a marketplace plugin in Claude Desktop on 3P and it runs correctly, yet other users report that it is broken. This difference can come from Git Large File Storage (LFS). The other devices hold a placeholder where the plugin's file should be, while the working device still has the complete file. A device can keep that complete copy if it fetched the plugin marketplace with Claude Desktop 20.12914.0 or earlier.